**Legacy prompt scaffolding and Claude model swaps**

Legacy scaffolding is prompt content left over from work with an older model. When an app migrates from an older Claude model to a current one, the newer model follows that scaffolding more literally. A model swap evaluated under a dated prompt can therefore put the candidate models in the wrong order, and it can even add cost. Auditing the prompt before comparing models keeps the ranking from being distorted in this way.